**Q: Best possible accuracy for multi-step JSON answers on Claude Sonnet 5.5 with structured outputs: which setting?**

Run `xhigh` effort with adaptive thinking. Effort is the main Claude API control for how much the model thinks, and on tasks such as totaling figures or ranking items into a schema, `xhigh` gives Claude Sonnet 5.5 its top accuracy. It does so even when the system prompt has no line asking the model to think first.

The price is more output tokens than `high` consumes. If that is too much, `high` effort plus "Think the problem through before you answer." at the end of the system prompt gets close to `xhigh` accuracy for a modest token increase. Leave room in `max_tokens` for both thinking and JSON.